Priya maintains internal tooling for a logistics team and wants to give her colleagues a typed shortcut in Claude Code, something they start themselves with a slash. She would rather copy a working sample than guess at the file shape.

Anthropic's GitHub repository anthropics/claude-plugins-official has one. Inside its example-plugin, the file `plugins/example-plugin/skills/example-command/SKILL.md` is an example user-invoked skill, meaning a skill that the user runs as a slash command. It demonstrates the frontmatter options, the settings block at the top of the file, along with the `skills/<name>/SKILL.md` layout. It opens like this:

```yaml
---
name: example-command
description: An example user-invoked skill that demonstrates frontmatter options and the skills/<name>/SKILL.md layout
argument-hint: <required-arg> [optional-arg]
allowed-tools: [Read, Glob, Grep, Bash]
---
```

Priya can read this file, make a directory under `skills/` for her own command, and put a `SKILL.md` of the same shape inside it.